**`sandbox.credentials` in Claude Code**

`sandbox.credentials` denies or masks credential files and variables for commands that run in the Claude Code sandbox, which isolates Bash commands on macOS, Linux and WSL2. Under it, `sandbox.credentials.envVars` denies or masks an environment variable for sandboxed commands, and `sandbox.credentials.files` blocks or masks reads of a credential file inside the sandbox. These three keys can go in any settings file: user, project, local or managed.